**Q: I disputed a Claude charge with my bank, and it's still open. I thought I'd ask Claude support for a refund in parallel, to see which one comes through first. Will that work?**

It won't. While a payment dispute is pending, the Claude Support team is unable to process a refund, because the disputed funds are pulled back immediately. That leaves two options. One is to keep working with your bank until the dispute is resolved. The other is to withdraw the bank dispute, which allows the Support team to process a refund for the Claude plan payment.